**`resources.list` then `resources.update`: token rotation in Python**

`client.beta.sessions.resources.list` and `client.beta.sessions.resources.update` work as a pair in the Python SDK for Claude Managed Agents (beta). The first supplies the resource ID of a mounted GitHub repository, and the second takes that ID as its positional argument, with `session_id` and the new `authorization_token` as keywords:

```python
listed = client.beta.sessions.resources.list(session.id)
repo_resource_id = listed.data[0].id

client.beta.sessions.resources.update(
    repo_resource_id,
    session_id=session.id,
    authorization_token="ghp_your_new_github_token",
)
```

`listed.data[0]` is the first resource in the list. The session keeps running during the rotation.